Customers of a tool-rental shop ask Claude whether a floor sander is free on Saturday, and Claude should check the shop's stock system. The check never arrives, because the shop's firewall rejects incoming connections from unknown addresses.

The stock system is exposed as an MCP server, a server that receives tool calls from Claude. Anthropic sends such requests from fixed outbound IP addresses, which the shop's network sees as incoming traffic. The firewall needs to allow both IPv4 ranges:

```text
160.79.104.0/21
153.61.208.0/20
```

These rules shouldn't be the server's only access control. Every Anthropic customer shares the two ranges, so a request from them shows that it came through Anthropic without showing which customer sent it. The shop needs a further check of its own in front of the stock data.